**We're on a Team plan, and a colleague told me Claude Science is just switched on for everyone in Claude now. Is that true?**

Only partly. Anthropic added a December 15 update to its December 2, 2026 changelog entry about Claude Science (beta), announcing that Claude Science had also become available in Claude on eligible Team and Enterprise plans. Two conditions come with that: the plan has to be eligible, and an Owner has to turn it on. It is not on for every member automatically. If your team doesn't see Claude Science in Claude, whether an Owner has turned it on is the thing to check.